A security engineer at a manufacturing company is writing a weekly audit job. It should see which add-ons extend Claude in the company, download their files, and read user information too, all without being able to alter anything.

The `read:org_audit` scope is made for security-audit integrations like this one. It is read-only. In the Plugins API, which serves Claude Enterprise organizations, it grants every `GET` endpoint, archive downloads included, so the job can call `GET /v1/organizations/plugins` and then `GET /v1/organizations/plugins/{plugin_id}/versions/{version}/content`. The same scope reaches the read endpoints of User management and the Compliance API, so a single key serves the whole job.

Two things are outside it: any write, and marketplace validation, the check of a plugin marketplace's content before connecting it. If the job later needs validation, its key needs `read:plugins` or `write:plugins`.